Never having to say the same nitpick twice about code that Claude writes is the goal named by one plugin in the Claude marketplace. Its listing describes eight gates that each task passes and a set of hard lines, among them "test first" and "nothing silent". That plugin, summarized by the phrase "Consistent code for Claude", is called Scapegoat.